# Capacity planning for an agent fleet with an advisor model

Adding the advisor tool (beta, type `advisor_20260301`, header `advisor-tool-2026-03-01`) to Messages API requests means two models do the work. The executor model generates most of the tokens, and it consults the advisor model for guidance through a server-side sub-inference. Each model has to be planned separately.

**Shared rate limits.** Advisor calls have no quota of their own. A fleet that uses `claude-opus-5-6` as advisor draws on the same per-model bucket as any service calling `claude-opus-5-6` directly, so both kinds of traffic belong in one estimate.

**Different symptoms.** Exhausting the executor's limit fails the whole request with HTTP 429. Exhausting the advisor's limit shows up only as `error_code: "too_many_requests"` inside the tool result. Two other codes also concern the sub-inference and appear in the same place: `overloaded` when it hits capacity limits and `execution_time_exceeded` when it times out.

**Transcript size.** The advisor reads the transcript, so long sessions can outgrow the advisor model's context window. The result then carries `prompt_too_long`.

**Bounding demand.** The `max_uses` parameter caps advisor calls per turn. After the cap is reached, the next call and all further calls in that turn return `max_uses_exceeded`. One exception applies: for a turn resumed with a resumption token (Resumable Messages, beta), the cap counts per request.

Nothing built in limits calls across a whole conversation. The application keeps its own count and takes the tool out of `tools` at its ceiling. Earlier `advisor_tool_result` blocks can stay in the history. When thinking blocks are in that history too, the removal can produce a 400 error unless `thinking.block_binding.prefix_mismatch_behavior` is `"drop_block"`, a beta setting that needs the `thinking-binding-controls-2026-08-01` header.